`webinar:write` and `webinar:write:admin`, two of Zoom's classic OAuth scopes, cover eight APIs for registrants and panelists. For registration they are Add a webinar registrant, Delete a webinar registrant, Update registrant's status, Perform batch registration and Update registration questions. For panelists they are Add panelists, Remove a panelist and Remove all panelists. The list comes from the classic scopes reference in the oauth skill of the partner-built Zoom plugin, in Anthropic's knowledge-work-plugins repository.